# Lecture notes: the three levels of a cached Claude prompt

**Idea.** Prompt caching in the Claude Messages API stores a prefix of the request so that later requests can resume from it. The prefix is built in the order `tools` → `system` → `messages`, and a change at any level invalidates that level plus all later ones. Eligible blocks are cached either automatically or by an explicit `cache_control` mark.

**Level 1: `tools`.** Holds tool definitions. Editing a name, a description or the parameters of a tool invalidates the entire cache, since both other levels build on this one.

**Level 2: `system`.** Holds the system content blocks. Losing this level takes the messages with it.

**Level 3: `messages`.** Holds the blocks in `messages.content`:

- text, in user and assistant turns
- tool use and tool results, in user and assistant turns
- images and documents, in user turns
- thinking blocks from previous assistant turns, cached alongside other content and counted as input tokens when read

Several changes stop at level 3. A new `tool_choice` value affects only message blocks. So does adding or removing an image, wherever in the prompt it occurs. When the API drops a thinking block that isn't preserved on a request, the cached prefix for that request changes from the block onward, and levels 1 and 2 are untouched.

**Actions that invalidate nothing.**

- Passing back, unchanged, thinking blocks that the receiving model can read.
- Setting `output_config.effort` to the model's own default, which is treated as omitting it.
- Sending an effort change in a `role: "system"` message inside `messages`, provided the model supports per-message effort.